Amara's consultancy registered a storage bucket with Anthropic before anyone on the project used Terraform. She is now moving the organization's setup into code and wants Terraform to manage that existing registration without creating a second one.

The Anthropic Terraform provider supports import for `anthropic_beta_external_storage`, the resource for External Storage, which is a bucket in the organization's own cloud account. The `terraform import` command takes the resource address and the storage's ID:

```shell
terraform import anthropic_beta_external_storage.example_beta_external_storage '<external_storage_id>'
```

Amara substitutes her own resource name and the real ID. An External Storage ID starts with `estrg_`. Through Claude Platform on AWS, storage whose `provider_config.type` is `aws` has its bucket ARN as its ID instead. One difference from a create applies to her plan: Terraform doesn't activate storage that it imports.